A veterinary technician wants to take the Friday after next off, but he hesitates to ask an AI assistant to file it. He worries that a loosely worded message could send in the wrong date, or that the assistant could change other things in his HR record.

UKG Bryte, the Claude marketplace plugin that connects an organization's UKG HR and workforce data to Claude, lists a single write capability: submitting time-off requests. It submits a request only after the user confirms the details. The technician can therefore ask for the Friday off and confirm the details before anything is sent to UKG. The other abilities in its listing are reads, such as looking up the employee directory or a time-off balance. After submitting, he can follow the request, because UKG Bryte also reads request status.